Noor installs Claude's programs on her university's SSH compute hosts herself, filling a folder on each one, and she struggles to keep every host exactly in step with staff laptops that update Claude Desktop. The university runs a third-party (3P) deployment with the `sshHostProgramsPreinstalled` setting.

Claude Desktop v19.39161.1 (2026-12-17) gave her some slack. It changed `sshHostProgramsPreinstalled` so that, if an SSH host lacked the exact versions Claude needs, Claude used older ones from the folder that the administrator fills.

The fallback had limits for both programs. Claude Code could be up to ten versions older, but not older than 2.1.347. The SSH helper had to come from the December 15, 2026 release or later. A host whose folder holds only Claude Code 2.1.340 falls outside the range, so Noor still has to refresh the folders, though a short lag is tolerated.